**Q: Which SDK languages should I worry about when reading session status for a paused agent on self-hosted Claude Managed Agents? We have services in Rust, PHP and Go.**

Rust and PHP need attention first. They are among the five SDKs that can throw an error when your code reads the field during a pause: C#, Java, PHP, Ruby and Rust.

The cause is a change of shape. While the agent is paused, every session that hasn't ended returns `status` as an object like the agent's own status object, where it would otherwise be a string. The field is spelled `Status` in C# and Go. Go isn't among those five SDKs, but the response changes for that service too, so any logic that assumes a string can break.